**Claude Security GitHub Action: the review and its receipt**

The Claude Security GitHub Action, the CI form of the Claude Security plugin for Claude Code, posts one comment review per pull request scan, never an approval or a request for changes. The line under the review's heading says whether the check passes, and why. Each scan also uploads a small artifact as its receipt. The workflow's last step must be kept as it is, because without it "Re-run all jobs" posts the comments again:

```yaml
- name: Receipt ${{ steps.claude-security.outputs.receipt }}
  if: always()
  run: "true"
```